A substitute covering a week of eighth-grade history needs pages she can photocopy and hand out without crossing out notes meant for the teacher.

Rule R1, output structure, in the social studies reference of Anthropic's `k12-lesson-differentiation` skill calls for that separation. It is the first of eight rules that the reference applies to every differentiated lesson, and it states: "1 cohesive teacher-facing differentiation plan + 3 pure student-ready worksheets. NEVER 3 hybrid per-level lesson plans." The teacher plan covers all levels in one document, and the worksheets are student-only. The hybrid pattern, three per-level documents that each mix teacher notes and student content, is named as a specific failure mode. So the substitute should have one plan to teach from and three worksheets for students.